**Comparison: Gamma's previous LLM and Claude 3 Haiku**

Gamma, an AI-powered presentation platform, compared the large language model (LLM) setup it had been using with Claude 3 Haiku in an A/B test. The findings here are Gamma's own, as reported in Anthropic's customer story and by co-founder Jon Noronha.

| Dimension | Before the test | With Claude 3 Haiku |
|---|---|---|
| Advanced use cases | Feedback was about 50% positive and 50% negative | Positive feedback increased 30% |
| Output quality | The baseline for Gamma's evaluations | Exceeded the previous LLM, according to Noronha |
| Cost | A concern as growth scaled | Significantly more cost-effective for Gamma's business, according to Noronha |
| Tone | "very salesy," in Noronha's words | More neutral and able to adapt to different audiences |

An advanced use case meant something like turning a long document into a presentation. Gamma's initial LLMs struggled with that kind of work even though they did well on simple tasks such as one-line prompts in English, and Noronha graded the even split in feedback as "an F."

The quality result surprised the team. "I had expected similar quality for lower cost, but Claude 3 Haiku exceeded our expectations," Noronha said.

Voice and tone drew an especially good response from Gamma's users. Noronha explained the earlier complaint: "People had been frustrated that the tone of all of these presentations sounded the same."